**No divergence versus no answer yet**

Cache diagnostics on the Claude API, where the platform supports it, can come back without naming a reason for a prompt-cache miss in two ways. In one, the server compared the requests and found them matching up to the final breakpoint; that is no proof that tokens were served from the cache, and it appears as `diagnostics: null`. In the other, the comparison had not finished in time, and the following turn is the one to check. That second case keeps the object and empties one field:

```json
{"cache_miss_reason": null}
```